**We iterate on our agent's configuration daily. Could a half-finished edit leak into tonight's scheduled run?**

Not unless you also move the deployment. A scheduled deployment in Claude Managed Agents (beta) runs one version of its agent and holds on to that version when the agent changes, so daytime edits leave tonight's run on the version it had before.

The same pinning means that finished improvements don't arrive automatically either. When an edit is ready, update the deployment and pass the same agent ID again in `agent` (`Agent` in C# and Go), which moves the deployment to the agent's latest version. Each deployment run record includes an `agent` object with a `version` number, showing which version that run used.